**I keep getting `predecessor_missing` from the Claude API, but I don't think I delete thinking anywhere. Where should I look?**

This preserved thinking kind means a `thinking` block went missing from the middle of the replayed sequence, and that often happens indirectly. Check four places:

- Filters on `type == "thinking"`.
- Serializers that discard block types they don't recognize, or skip `thinking` blocks that are empty.
- A hand-written stream parser that loses the `signature_delta`.
- Retry logic that strips thinking and keeps no record of having done so.

A close relative fails differently. When a serializer keeps the block but omits its empty `thinking` field, the request gets a 400 instead of this diagnosis.